Jun is a cloud administrator whose team uses Claude by way of a Google Cloud project. A product manager asks him what is stored for one client, and he has the `gcloud` tool ready but doesn't know which address to call.

For Google Cloud (Anthropic managed), the beta Get User Profile endpoint of the Claude API is reached at `claude.googleapis.com`. It returns a user profile, the record of an entity that a platform serves:

```bash
curl https://claude.googleapis.com/v1/projects/$ANTHROPIC_GOOGLE_CLOUD_PROJECT/locations/global/claudeOrganization/invoke/v1/user_profiles/$USER_PROFILE_ID \
    -H 'anthropic-version: 2026-10-21' \
    -H "Authorization: Bearer $(gcloud auth application-default print-access-token)"
```

The path names his project, then `locations/global/claudeOrganization/invoke`, and ends with `/v1/user_profiles/` plus the profile ID. The bearer token comes from `gcloud auth application-default print-access-token`, and the version header is `anthropic-version: 2026-10-21`.